A founder running a small online store wonders whether one AI model can coordinate the whole job of winning customers through ads, rather than only writing a headline here and there. Advolve offers a working example. It is a small, AI-native B2B company that describes its product as Service-as-a-Software, and it sells to other businesses. Advolve builds on the Claude Platform and places Claude at the center of its AI platform as the orchestrator, meaning the component that coordinates the other parts of the system. In that role, Claude is used to automate the entire digital customer acquisition process. According to Anthropic's Advolve case study, the platform enables companies to reach human-level performance when managing multi-million dollar advertising budgets.